**Q: I juggle several legal matters at once, and honestly my chats and files end up all over the place. Does the AI Lawyer plugin for Claude have some way to keep each matter's material together?**

Yes, that is the job of the case-organization skill in the AI Lawyer plugin. The skill organizes work in AI Lawyer into cases, where a case is created for a matter and holds the related chats and documents. The Claude marketplace listing gives the skill four functions: it creates a case for a matter, moves chats and documents into that case, sets standing instructions, and reports what a case holds. That last function means the skill can tell you which material has been gathered under a given matter.